**Q: I appended a check to the end of one of my Claude Code skills. How do I know it's actually being run?**

Invoke the skill on a fresh task and confirm that the new step runs as part of the output. That is the test Delba de Oliveira of the Claude Code team gives, in her July 22, 2026 article, for an embedded verification step, meaning a check written into the body of the skill that produces the work. If your skill ends by telling Claude to run eslint on the new file, for instance, look for the eslint run in that fresh session. When the step doesn't appear, her diagnosis is that the skill's description or its earlier instructions aren't pulling the appended check in.